To learn whether a newer version of the piece linking Blender with Claude Desktop is out, look at Blender's status bar. Blender notifies you there whenever updates become available. The piece in question is the add-on that was dragged into Blender during setup and that Claude's Blender connector depends on.